**`slack_parent_channel` and `slack_workspace` under `items.sources.enabled`**

`items.sources.enabled.slack_parent_channel` and `items.sources.enabled.slack_workspace` are two of the settings levels that a channel's `enabled` value (whether Claude is on) can come from in the Anthropic Terraform provider's `anthropic_beta_claude_tag_slack_channels` data source. The first carries `slack_channel_id`, the parent channel's identifier, which starts with `slch_`. The second carries `slack_workspace_id`, the workspace's identifier, which starts with `slws_`. Both are read-only Strings.

```text
items.sources.enabled.slack_parent_channel.slack_channel_id   (starts with slch_)
items.sources.enabled.slack_workspace.slack_workspace_id      (starts with slws_)
```